**Troubleshooting: tracing a listener in the email-agent demo**

This entry covers the email-agent demo in the anthropics/claude-agent-sdk-demos repository, where TypeScript listeners respond to email events.

**A new message arrived and the listener seems not to have acted.** Follow the event's path in order. The message fires `email_received` to the ListenersManager, which looks for matching listeners, calls each as `handler(email, context)`, receives the result and logs the execution. All executions are logged with timing and results, so the log shows whether the handler ran and what it returned.

**The handler ran, but the outcome is wrong.** Work out which layer served the call. Listeners such as the Finance Labeler, Newsletter Archiver and Priority Detector form the code layer. They talk to ListenerContext, which shares the SDK layer with the ListenersManager and routes each request onward. A `callAgent()` request reaches the AI layer of Claude subagents and comes back as structured output. `addLabel()` and archive operations reach the IMAP Manager, and `updateEmailFlags()` reaches the database; those two components make up the email layer. A wrong classification therefore points toward the prompt, schema or listener logic, whereas labeling and archiving pass through the IMAP Manager. The Finance Email Labeler example marks its `callAgent()` option as applying "when callAgent is implemented", with keyword heuristics as the current implementation.

**The fix is unclear in scope.** The listener pattern is meant to let behavior change without modifying the core system. A listener has full access to email operations plus AI reasoning, and schema validation keeps AI output type-safe, so start by editing the listener file.

**An edit needs testing.** During development, listeners reload on file changes, so saving the file loads the new version.